Avoiding a repeated word in a settings menu

In a spreadsheet product for financial analysts, the sidebar has a menu titled "Agents" that lists the automated helpers a user can turn on. One of them is built on Claude Managed Agents, a beta feature of Claude Platform. The UX writer dislikes how "Agents > Claude Agent" repeats itself and wonders whether the shorter name is acceptable.

It is. The branding guidelines for partners integrating Claude Managed Agents allow the bare name "Claude" when it appears within a menu already labeled "Agents". The sidebar meets that condition, so the entry can read simply "Claude".

The permission depends on the menu's label. If the team renames the menu to "Tools" or moves the entry into a general dropdown, the condition no longer holds, and "Claude Agent", the preferred form for dropdown menus, is the label to use.